# Incident review: a helper function that dropped two settings

**Summary.** An internal tool that starts Claude Managed Agents sessions gained an option to pick the model for a single run. Sessions started with that option ran without the effort level and geography pin configured on the agent.

**Setup.** The agent's stored `model` object held an effort level and an `inference_geo` pin, which fixes the geography that serves model requests:

```json
{"id": "claude-opus-5-6", "effort": "high", "inference_geo": "us"}
```

The new helper built a per-session `model` override from the chosen ID only:

```json
{"id": "claude-opus-5-6"}
```

**Cause.** The author assumed that the platform would layer the override on top of the agent's settings. A per-session `model` override instead takes the place of the agent's whole `model` object.

- The agent's `high` effort was not inherited. Those sessions ran at the default effort level of `claude-opus-5-6`, even though the ID matched the agent's.
- Omitting `inference_geo` cleared the pin for those sessions, so their model requests followed the workspace's default inference geo. The stored agent was unchanged.

**Fix.** The helper now writes `effort` and `inference_geo` into every override where the run should keep them. Both fields are applied when they appear inside the override's `model` object. The helper also handles a 400 response, which is returned when the selected model doesn't support the requested effort level or doesn't support geographic inference pinning.

**Affected sessions.** The pin can't change mid-session, so runs meant to use `"us"` were started again as new sessions with the complete override.